**Finding the upgrade steps for version 2 of the Anthropic Ruby SDK**

Tomasz maintains a Ruby application for a small translation agency, and the app calls Claude through the Anthropic Ruby SDK. He wants to move it to version 2 of the SDK, so he opens the `anthropics/anthropic-sdk-ruby` repository expecting a list of upgrade steps. The migration note he finds there is a single sentence that lists no steps, and he starts to think he will have to work out the changes by comparing versions himself.

What he needs is the migration guide in the Claude API docs. The repository's note exists to send readers to that guide, which is where the upgrade to version 2 of the Ruby SDK is documented. Tomasz should go to the Claude API docs, open the migration guide, and follow it while updating his application.